**I added `cache_control` to my Claude request in Ruby and it ran without errors, but I honestly can't tell whether anything got cached. Where do I look?**

Check the `usage` object on the response. The Anthropic Ruby SDK exposes two prompt caching counters there: `message.usage.cache_creation_input_tokens` and `message.usage.cache_read_input_tokens`. The first covers cache creation, and the second covers reads from the cache, which are the hits you want to confirm.

```ruby
message = client.messages.create(
  model: :"claude-opus-5-6",
  max_tokens: 16000,
  system_: [
    { type: "text", text: long_system_prompt, cache_control: { type: "ephemeral" } }
  ],
  messages: [{ role: "user", content: "Summarize the key points" }]
)

puts message.usage.cache_creation_input_tokens
puts message.usage.cache_read_input_tokens
```

Print both values for each request and compare them across repeated calls.